With only a terminal open, Ingrid, an operations engineer at an energy company, needs to turn down everyone waiting for one connector. She does not want to write a program for a single decision.

A curl call to the Claude API's Deny Connector Request endpoint is enough:

```bash
curl https://api.anthropic.com/v1/organizations/connector_requests/$DIRECTORY_CONNECTOR_ID/deny \
    -X POST \
    -H 'anthropic-version: 2026-10-21' \
    -H 'anthropic-beta: ce-connectors-2026-09-16' \
    -H "Authorization: Bearer $ANTHROPIC_API_KEY"
```

`DIRECTORY_CONNECTOR_ID` holds the `mcpd_`-prefixed ID of the connector's directory listing, and `ANTHROPIC_API_KEY` holds an Admin API key with the `write:connector_requests` scope. The command sends no body, so `block` keeps its default of `false` and the call sets no block. Dropping the `anthropic-beta` line produces a `404`. The Connectors API is in beta and works for Claude Enterprise organizations only, not Claude Platform (Claude Console) organizations or those with HIPAA readiness enabled.